`agent.query`, `agent.stream`, `agent.tool_execution`, and `agent.compaction` are Claude for M365 OpenTelemetry spans that each carry `agent.surface`, `agent.vendor`, and `session.id`, so any of them can be filtered on its own. When the user has a Claude account or Claude for Government sign-in, the four also carry `user.email`, `user.bucket`, `user.account_uuid`, and `organization.id`. None of these attributes is present on `agent.subagent_stream`.